A developer on an observability team has helper code for fetching service metrics and wants her plugin's agent to point at it without hard-coding a path from her own laptop. The example deployment-orchestrator agent in the sample `enterprise-devops` Claude Code plugin, part of the plugin-structure skill in Anthropic's plugin-dev plugin, shows how. It references the plugin's shared `lib/` code through `${CLAUDE_PLUGIN_ROOT}`, the variable the skill uses for portable path references. For monitoring, the agent file contains:

```javascript
const { DatadogClient } = require('${CLAUDE_PLUGIN_ROOT}/lib/integrations/datadog')
const metrics = await DatadogClient.getMetrics(service, timeRange)
```

The first line loads `DatadogClient` from `lib/integrations/datadog.js` in the sample's directory tree. The second awaits `getMetrics` with a service and a time range. She can place her helper under `lib/` and reference it with the same prefix.